"Study Assessments and Procedures" is the title of Section 8 in the FDA clinical protocol template included with the clinical-trial-protocol skill (anthropics/healthcare repository). No text is entered directly under that heading; content belongs under its subheadings. The first of them, Section 8.1, Efficacy Assessments, lists and describes all study procedures and evaluations done to support the determination of efficacy, as per the primary and secondary objectives outlined in the protocol.